Anthropic's prompt engineering reference, "Prompting best practices," serves current Claude models, a group that includes Claude 4.6 and later models and Claude Haiku 4.5. Its first part, model-specific guidance, shows where a single model behaves differently and what to change in your prompt. General techniques come second, spanning general principles, output and formatting, tool use, thinking, agentic systems and capability-specific tips. Migration considerations, the third part, explain what to change in prompts written for earlier generations.